The R&D Expenses template is part B of Step 3 (Model Operating Expenses) in Task 2 of the initiating-coverage skill, from the equity-research plugin in Anthropic's financial-services repository. It models research and development spending in six rows, where "Comp per head" means compensation per head. The row labels, without the year columns, are:

```
Research & Development
R&D Headcount
R&D Comp per head
R&D Personnel Costs
R&D Other Costs
Total R&D
% of Revenue
```